Amara keeps ten hosts running all night so that Claude Code cloud sessions never wait, though most sit unused. She would rather start machines when work arrives.

Claude Code self-hosted environments, in public beta on Team and Enterprise plans, include an optional autoscaling orchestrator that starts runners as sessions queue. It is the `self-hosted-runner orchestrator` subcommand, and it runs on Linux or macOS hosts. Five flags carry over from the runner: `--api-url`, `--environment-secret-file`, `--hooks-dir`, `--health-port`, and `--log-level`. They have the runner's defaults and, where the runner's flag has an environment variable, the same variable.

One difference matters. For the orchestrator, `--hooks-dir` is required, and the directory must contain a `spawn-runner` hook, which is the hook that starts the on-demand runners.

```
claude self-hosted-runner orchestrator --hooks-dir /etc/claude/hooks
```